**Nobody on my team has admin rights in the Claude Platform organization that Refresh complains about. Are we stuck?**

You aren't. When **Refresh** on a linked cloud account in the Verification Portal reports "The Claude Platform organization on this account is already managed under another Verification Portal profile", there are two ways forward. One is to sign in as an admin of that organization. The other, which fits your case, is to contact Anthropic support through https://support.claude.com/en/articles/9015913-how-to-get-support.

In your request, include your organization's name, the ID of the cloud account (the AWS account, Google Cloud project, or Azure subscription), and the message exactly as the portal displayed it.